Just after submitting 3,000 tasting-note requests to Claude, a wine retailer's developer realizes that the prompt asks for English and the shop needed French. She looks for a way to edit the prompt in place.

The Message Batches API, which processes Messages requests asynchronously, has no such edit: a submitted batch cannot be modified. The way to change it is to cancel the current batch and submit a new one with the corrected prompt. In the Python SDK:

```python
import anthropic

client = anthropic.Anthropic()

MESSAGE_BATCH_ID = "msgbatch_01HkcTjaV5uDC8jWR4ZsDV8d"

message_batch = client.messages.batches.cancel(
    MESSAGE_BATCH_ID,
)
print(message_batch)
```

Cancellation might not take effect immediately. Right after the call, the batch's `processing_status` is `canceling`, and polling shows when it reaches `ended`. The canceled batch might hold partial results for requests processed before the cancellation, so some English notes may already exist.